A property-management startup lets the server judge its agent's tool calls and built no approval screen, expecting every call to run or be refused. One afternoon a session stops partway through filing maintenance tickets.

The `auto` permission policy in Claude Managed Agents has a third outcome. When the server reaches no determination, it can pause the call for your approval, and the tool-use event shows:

```json
{
  "evaluated_permission": "ask",
  "evaluation": {
    "type": "auto",
    "evaluated_permission": { "type": "ask", "reason_code": "indeterminate" }
  }
}
```

Here `"ask"` says the call is waiting, and the reason code `indeterminate` says the server did not decide. The session pauses exactly as it would under `always_ask`, so the application needs a path for answering. It replies with a `user.tool_confirmation` event whose `tool_use_id` is the paused event's ID:

```json
{ "type": "user.tool_confirmation", "tool_use_id": "sevt_abc123", "result": "allow" }
```